**Q: At what point am I supposed to find out what a new connector can see in my systems? Do I have to ask?**

Before it is created, and without asking. The build-connector skill in Anthropic's Small Business plugin tells Claude to say what a connector will be able to see and do up front, and it treats connecting first and mentioning scope only on request as a failure. Its reasoning is that an owner who doesn't know the scope can't meaningfully say yes. The skill's example for a Zapier connection begins:

```
The Zapier connection needs ServiceTrade connected inside your Zapier
account. It'll see work orders and customers. It can't change anything or
see billing.
```